**Briefing for sales reps: reading and saving contacts with the Common Room plugin**

*Subject: the contact-research skill in the partner-built Common Room plugin for Claude (anthropics/knowledge-work-plugins)*

**What a profile looks like.** The skill's template carries the heading "[Contact Name] — Profile". It opens with Overview and Details, continues through Scores, Recent Activity, Website Visits, Spark Profile and Segments, and finishes with Account Context and Conversation Starters. The middle five depend on data, so each shows up only when Common Room returned that data. Spark Profile draws on Spark, Common Room's research into a contact's background, influence signals and persona.

**Where to look first.** Claude is instructed to lead with Recent Activity, which spans the last 60 days in 3–5 dated bullets. When the newest item is more than 30 days old, the skill tells Claude to flag that.

**What happens before a save.** The skill has Claude ask for permission ahead of every write and display the fields and values involved. It also forbids inventing contact details.

**What a save does to an existing record.** Contacts in Common Room upsert, according to the skill. An upsert creates a record or updates one, so if the contact being saved is already there, the save updates it.

**What to expect after a save.** Claude is told to report what was saved. Anything that was rejected is to be reported as well, along with the reason for the rejection.